The Claude Docs download in the Compliance API, a beta capability for Claude Enterprise organizations, responds with a ZIP archive. Inside is one Word (.docx) file for every tab of the document that holds text. Three things are left out of the archive: the document's comments, its uploaded files, and its edit history. The request is `GET /v1/compliance/apps/code/artifacts/{artifact_id}/content?multi_file_format=zip`, and what comes back is the current text.